A climbing gym's route-setting assistant runs on Claude Managed Agents and saves notes between sessions. When a note is wrong, the head setter opens a chat and asks the agent to fix it, which is slow and hard to check.

Those notes live in a memory store, a workspace-scoped collection of small text documents that persists across sessions. Inside a session the agent edits them with its ordinary file tools, but application code can also manage them directly, host-side, through `client.beta.memory_stores.memories` in the Python SDK. These calls are meant for review workflows, correcting bad memories and seeding a store out-of-band.

```python
mem = client.beta.memory_stores.memories.retrieve(memory_id, memory_store_id=store.id)
client.beta.memory_stores.memories.update(
    mem.id,
    memory_store_id=store.id,
    content="The north wall is reset on Mondays.",
)
```

Memory stores are in public beta. The SDK sets the `agent-memory-2026-07-22` header automatically, and adding `managed-agents-2026-04-01` to these calls returns a 400.